Samuel, a backend developer, wants to borrow ideas for his own agent harness and needs a map of which file does what before he starts reading code.

The Autonomous Coding Agent Demo, in the `autonomous-coding` folder of Anthropic's claude-quickstarts repository, is laid out like this:

```
autonomous-coding/
├── autonomous_agent_demo.py  # Main entry point
├── agent.py                  # Agent session logic
├── client.py                 # Claude SDK client configuration
├── security.py               # Bash command allowlist and validation
├── progress.py               # Progress tracking utilities
├── prompts.py                # Prompt loading utilities
├── prompts/
│   ├── app_spec.txt          # Application specification
│   ├── initializer_prompt.md # First session prompt
│   └── coding_prompt.md      # Continuation session prompt
└── requirements.txt          # Python dependencies
```

For session logic Samuel opens `agent.py`, and for SDK configuration `client.py`. Command validation is in `security.py` and progress tracking in `progress.py`. The file `prompts.py` holds prompt loading utilities, while the `prompts/` folder holds the application specification and the two prompts, one for the first session and one for continuation sessions.